The telemetry destinations API reference for Claude Platform is filed under the beta organization section of the API docs. Its URL is `https://platform.claude.com/docs/en/api/beta/organization/telemetry_destinations.md`. It describes every request field and the response fields for telemetry destinations, which are the destinations added for OpenTelemetry API tracing. The requests covered are create, list, update, delete and test.